**Q: Full tool list for the Product Hunt plugin in Claude's marketplace?**

The Claude marketplace listing for the Product Hunt plugin shows 18 tools, in alphabetical order:

- `find_alternatives`
- `find_investable_startups`
- `get_categories`
- `get_launch`
- `get_launch_context`
- `get_leaderboard`
- `get_my_account`
- `get_product_profile`
- `get_products`
- `list_my_launches`
- `open_launch_editor`
- `prepare_launch_asset`
- `search_launches`
- `semantic_product_search`
- `start_launch`
- `submit_feedback`
- `submit_launch`
- `update_launch`

Seven of the names begin with `get_`, two with `find_` and two with `submit_`. The listing gives the names only, without parameters or per-tool descriptions. It describes the plugin as a whole as covering software research on Product Hunt's launch history and the creation and management of your own launches.